**"Claude is unavailable for this email" and "Can't check this email's label"**

Both messages in Claude for Outlook relate to sensitivity labels. They mean that your organization blocks sensitivity labels, and that either the email carries a blocked label or Claude could not check its label. In such organizations, "Can't check this email's label" appears on received email until Microsoft Graph consent is granted. That consent is the one-time tenant-wide grant through which the add-in reads mail and calendar data.